**Why 720 hours shows up in tunnel renewal**

Thirty days equal 720 hours, and that is the remaining lifetime at which a Claude Enterprise MCP tunnel's Docker Compose install renews its 90-day server certificate. Renewal depends on a job that you schedule every day, except where the install uses your own server certificate. The job calls the setup component with `--output=dir:/data --renew-before=720h`, and the subcommand that takes those flags is `renew-cert`:

```bash
cd /path/to/mcp-tunnel && docker compose run --rm -T setup renew-cert --output=dir:/data --renew-before=720h
```